**We have a script that produces the credential for model requests, and a mix of Macs and Windows laptops. How do we hook it up in the Claude Desktop 3P admin console?**

On the **Connection** page of the Enterprise Admin Console, choose **Helper script** as the credential kind. A script that supplies a credential or header for model requests belongs in the **Helper script** field.

Because your fleet runs both macOS and Windows, each operating system gets its own path. Put the macOS path in **Helper script** and the Windows path in **Helper script (Windows)**. The Windows path should be a full path with its drive letter, in a folder under `C:\Program Files`. Install the script on every device, in a folder that only administrators can change.